**Q: Inherited an old Claude integration that imports `httpx` everywhere. Before I hunt through it by hand, does an upgrade path to `anthropic` 1.0 exist?**

Two resources cover code written for the `httpx`-based Anthropic Python SDK. One is a command:

```
/claude-api upgrade python
```

The other is the v1 migration guide, `MIGRATION.md` in the anthropics/anthropic-sdk-python GitHub repository, at https://github.com/anthropics/anthropic-sdk-python/blob/main/MIGRATION.md.

Those imports matter because the `anthropic` package has been built on `httpx2` rather than `httpx` since version 1.0. An object from the `httpx` package, such as `httpx.Client` or `httpx.Timeout`, is rejected or fails at request time when it is passed to the SDK.